# Worked example: finishing the `hello_world` task in MCP

`hello_world` is a tool with no arguments that must ask the user for a name. It illustrates the MCP Tasks Extension in SEP-2663 (created 2026-04-27, status Final), a record of the accepted design that the current MCP specification may supersede. The trace starts with task `786512e2-9e0d-44bd-8f29-789f320fe840` already in `"input_required"` status.

**The question.** A `tasks/get` response holds `inputRequests`, an object of keyed server-to-client requests. Its one entry, keyed `name`, has the `method` `elicitation/create`. Its `params` give the `mode` `"form"`, the `message` "Please enter your name.", and a `requestedSchema` describing an object with a required string property `name`.

**The answer.** The user enters a name, and the client calls `tasks/update`. The key in `inputResponses` is again `name`, matching the request:

```json
{
  "jsonrpc": "2.0",
  "id": 6,
  "method": "tasks/update",
  "params": {
    "taskId": "786512e2-9e0d-44bd-8f29-789f320fe840",
    "inputResponses": {
      "name": { "action": "accept", "content": { "input": "Luca" } }
    }
  }
}
```

**The acknowledgement.** The reply carries no task state and no greeting:

```json
{ "jsonrpc": "2.0", "id": 6, "result": { "resultType": "complete" } }
```

Processing happens asynchronously. The following `tasks/get` (id 7) shows the status back at `"working"`.

**The result.** After the tool finishes, the server saves its final `CallToolResult` and marks the task `"completed"`. The next poll returns that tool result nested in the task object under `result`:

```json
{
  "jsonrpc": "2.0",
  "id": 8,
  "result": {
    "resultType": "complete",
    "taskId": "786512e2-9e0d-44bd-8f29-789f320fe840",
    "status": "completed",
    "createdAt": "2025-11-25T10:30:00Z",
    "lastUpdatedAt": "2025-11-25T10:50:00Z",
    "ttlMs": 3600000,
    "pollIntervalMs": 5000,
    "result": {
      "content": [{ "type": "text", "text": "Hello, Luca!" }],
      "isError": false
    }
  }
}
```